**What is SuperBooks? I saw it in the Claude marketplace and can't tell who it's for.**

SuperBooks is bookkeeping software aimed at freelancers and small teams. Its listing in the Claude marketplace, at claude.com/marketplace/plugins/superbooks, carries the tagline "Financial OS for small businesses". The listing offers a connector that can be added to Claude, so that Claude can work on a user's books from that user's own SuperBooks account. A solo designer tracking client invoices or a small team sorting its bank transactions fits the audience that SuperBooks describes.